**Can I pass any project ID to `project_ids[]`?**

*I'd like to list remote sessions per project through the Compliance API. I have a mix of project IDs and was going to feed them all into the filter.*

Sort them first. The `project_ids[]` filter, added to the remote session list on November 30, 2026, returned the sessions of the projects you name but took only the IDs of projects in the new projects experience (in beta for Claude Enterprise organizations). The Compliance API's project endpoints marked those projects in two ways: `is_coordinated` was set to `true`, and the ID started with `chan_`. Select the projects that match, then send those IDs. Their sessions came from the remote session endpoints.